# Questions and answers: fixing a Claude Code scheduled task's configuration

These answers cover cloud scheduled tasks in Claude Code, a research preview feature on Pro, Max, Ultra, Team, and Enterprise plans. Each task has a detail page, and the menu next to its name offers **Edit**.

**My task switched itself off with a usage credits notice. Why?**

Its model requires usage credits on your plan, and in that case claude.ai can skip the next run and turn the task off. Turning it back on from the detail page uses usage credits. To avoid that, change the model first and then turn the task on.

**What does Unavailable environment mean?**

You may see it in the cloud environment selector under **Edit** after the warning "The last run didn't start because its environment couldn't be found or used." The environment was archived or is no longer available to your account, so choose a different one and save. If the selector doesn't show that label, click **Run now** to retry, or select another environment and save.

**History says "The last run didn't start because some of its settings weren't accepted." Which setting?**

The **Edit** dialog doesn't point to it. Go through each setting, including the name, prompt, model, repositories, environment, connectors, and triggers.

**The warning reads "The last run was blocked because it couldn't access something it needs, or your organization's policy doesn't allow it." Who fixes that?**

Begin with your own GitHub access and make sure it covers the task's repositories. When access is fine, ask an Owner of your Claude organization whether a policy is blocking the task.